For products, the Managed Agents version of the shopping agent in Anthropic's commerce-agents repository has `search_products` and `get_product_details`. For the cart it has `get_cart`, `add_to_cart`, `update_cart_item` and `remove_from_cart`. Preferences and memory are covered by `get_preferences`, `save_memory` and `recall_memories`, and orders by `get_orders` and `get_order_status`. The last two are `search_policies` and `get_fulfillment_options`. These 13 are called storefront tools, and all come from the `storefront` MCP server.